# Troubleshooting 400 errors from inline tool definitions (Claude Messages API)

An inline tool definition is a `tool_definition` object inside a `tool_addition` block of a mid-conversation `role: "system"` message. The feature is in beta under the `inline-tools-2026-09-15` header on the Claude API, Claude Platform on AWS, Claude Models on Google Cloud (Anthropic managed) and Microsoft Foundry, with supported models such as `claude-opus-5-6`. For the first two errors below, inspect `error.details.error_code`.

**`tool_name_conflict`.** The definition took a name that belongs to a different type of tool. Choose another name. Upgrading a tool to its newer version under the same name is allowed, since the two versions are not treated as different types.

**`available_tools_limit_exceeded`.** One of four ceilings was crossed:

* The deferred tools available after some message number more than 10,000.
* The tools defined after the first user message, and available after some message, number more than 10,000.
* Definitions sent after the first user message that remain available after some message add up to more than 4 MB (4,194,304 bytes).
* The rendered tool text exceeds 4 MB (4,194,304 bytes).

**An error saying computer use or browser use can't be defined in a message.** The beta excludes both tools from definition by value. Move the tool into the top-level `tools` array and have the `tool_addition` block point at it with a `tool_reference`.

**A 400 when every entry in `tools` has `defer_loading: true`.** An all-deferred array is rejected unless two things are both true: the request sends `inline-tools-2026-09-15`, and `messages` contains a `tool_addition` block. Meeting both conditions avoids the error, but the first tool defined by value then costs one full prompt cache miss. The better fix is to keep one non-deferred tool in `tools`, and a tool search tool counts as one.